A team running an automated research assistant for investment memos has stayed on Claude Fable 5, assuming the older version must be the cheaper one. The base prices on Claude Platform show the reverse.

Claude Fable 5 and Claude Fable 5.1 both cost $10 per million input tokens and $50 per million output tokens. Claude Fable 5.2 costs $8 for input and $40 for output. A job that reads one million tokens and writes one million tokens comes to $60 at base prices on either older version and $48 on Claude Fable 5.2.

The older versions bring no extra capacity either: Claude Fable 5, 5.1 and 5.2 each have a 1M-token context window and 128K tokens of max output. To switch, the team sends the Claude API ID `claude-fable-5-2`.